A logistics startup is writing a dispatch assistant that should remember each warehouse's quirks from one shift to the next. The team hasn't settled on a cloud provider and worries that the choice will decide whether the assistant can remember anything at all.

Memory stores, which give Claude Managed Agents persistent memory across sessions, are offered in beta through the Managed Agents API on four platforms: the Claude API, Amazon Bedrock, Claude Platform on AWS, and Claude Models on Google Cloud (Anthropic managed).

The details differ. Amazon Bedrock takes the beta header `managed-agents-2026-04-01` on memory store requests, while the other three take `agent-memory-2026-07-22`. Sessions on self-hosted environments can't use memory stores on Claude Platform on AWS or on Claude Models on Google Cloud (Anthropic managed). The team can weigh those differences when choosing among the four.